**`stats` and `usage` on a session thread (Amazon Bedrock)**

`stats` and `usage` are two nullable fields of the session thread object in the beta Claude Managed Agents API on Amazon Bedrock. `stats` holds timing statistics for the thread, and `usage` holds its cumulative token usage. Both are null until the thread first runs. A populated `stats` object looks like this:

```json
{
  "stats": {
    "active_seconds": 0,
    "duration_seconds": 0,
    "startup_seconds": 0
  }
}
```